**The `actor` field**

`actor` holds the sender that Anthropic recorded for a flagged message, as returned by a message read in the Safety Cases API (beta, part of the Compliance API). A message has at most one recorded sender, and the field is `null` when Anthropic recorded none. Finding the person who actually wrote the prompt takes another step: look the message ID up in your own logs.